**My understanding is that Claude can see feature flags in the On-Call Kit but isn't allowed to change them. Correct?**

Correct. The deploy-rollout triage reference in Anthropic's On-Call Kit (anthropics/oncall-kit) allows Claude to read flag state and change history through the `flags` binding, the kit's connection to the team's flag data. The reason given is that flag changes are timeline events exactly like deploys. The same file says that Claude never touches a flag itself, and it cites rule 1 of the kit's CLAUDE.md for that limit. A human executes each step of a flag ramp. After every step, verification is the bounded three-check watch, which is step 9 of the kit's triage procedure, run against the metric named in the ramp plan.